**Q: What params does an MCP discovery request need?**

Only the standard `_meta` object. In the Model Context Protocol (MCP) specification version 2026-07-28, the `server/discover` method, which asks a server for its versions, capabilities and identity, has no other body parameters. In the example below, `_meta` carries the protocol version, the client's name and version, and the client's capabilities:

```json
{
  "jsonrpc": "2.0",
  "id": "discover-1",
  "method": "server/discover",
  "params": {
    "_meta": {
      "io.modelcontextprotocol/protocolVersion": "2026-07-28",
      "io.modelcontextprotocol/clientInfo": {
        "name": "ExampleClient",
        "version": "1.0.0"
      },
      "io.modelcontextprotocol/clientCapabilities": {}
    }
  }
}
```

The three keys are `io.modelcontextprotocol/protocolVersion`, `io.modelcontextprotocol/clientInfo` and `io.modelcontextprotocol/clientCapabilities`. This example client sends an empty capabilities object.